A quality assurance specialist doubts that machine-translated code gets a real check when the checker is inclined to approve it. She asks how review works in Anthropic's Claude Code Migration Kit. Its `CLAUDE.md` answers that reviewers are "adversarial, separate, and read-only."

Each unit of work gets two reviewers, running in separate contexts. They assume the work is wrong and touch nothing. Every finding they report must cite either a rule from the migration rulebook or a source line. When the two disagree, a third reviewer rules on the point, and that ruling defaults to not-confirmed.

Changing the code is a different role. Fixers do it, and they apply confirmed findings only. A disputed finding that the third reviewer leaves at not-confirmed is therefore not acted on.